# Questions and Answers: Giving Each Team Its Own Setup on Claude Enterprise

**How does a custom role reach a team?**
Through groups. Go to Organization settings > Groups, click "Add group" to create one for each team or tier, and assign each group to the custom roles you created. Add members to the groups, and set their role to "Custom" so the role's grants take effect. Organizations with SCIM directory sync can sync groups from their identity provider, but those using Invite only or JIT provisioning can use only manually created groups for role-based access.

**Can two teams start conversations on different models?**
Yes. Each role's Models tab has an optional **Default model** setting that picks the model new conversations start on for that role. Only models the role has access to can be chosen.

**Must the Models tab be configured?**
No. The tab, found next to Connectors under Organization settings > Roles, controls model access, per-model effort caps, and the starting model. Without configuration, a new role can use every model enabled at the organization level, at any effort level, and starts on the organization default model.

**Can one team skip connector sign-ins while another uses personal accounts?**
Yes, because **How members connect** is a dropdown on each role's Connectors tab. "Managed authorization (beta)" connects the role's members automatically through the identity provider without their signing in. "Individually" has them sign in to each connector with their own account. "Set per connector" lets a role mix the two methods, connector by connector.